Savings ceilings and expected savings for Claude API cost levers are planning numbers. They exist to order a shortlist and to decide which levers, such as prompt caching or batch processing, deserve testing. They are not results and should not be reported as money saved. The results are the measurements taken during validation, when each change is tried one at a time and then kept or reverted.